**We normally log full request headers at our gateway. With Claude Tag calling us, is that fine, or what should we be recording instead?**

Full header logging would capture the token, because a gateway connected through Claude Tag's Federated agent access receives the identity token in the `Authorization: Bearer` header. The token itself should never be logged, by a gateway or by any other verifier.

Record two things instead: the token's subject, which is the `sub` claim, and the decision you made about it. The subject names both the organization and the agent behind the request, so a log line holding the subject and "accepted" or "rejected" tells you which agent called and what happened.